Amara manages a design-systems team whose members mostly work in the browser and don't use GitHub's `gh` command-line tool. She wants Claude working on their private component library and, later, fixing their pull requests.

For Claude Code cloud sessions, which run on cloud infrastructure, the fitting connection method is the Claude GitHub App. Each member authorizes the app during web onboarding. This method is best for browser onboarding and for teams that want Auto-fix, the feature that auto-fixes pull requests.

After authorization, sessions can reach any public repository. Private repositories are reachable only when the Claude GitHub App is installed on them, so authorizing it isn't enough for the component library. Amara has the app installed on that repository, which also enables Auto-fix for pull requests in it.